# How to connect a Rust client to a local MCP server with rmcp

These steps use `rmcp` 3.4, the Rust SDK for the Model Context Protocol (MCP), with the features `client`, `transport-io` and `transport-child-process`. They follow the `connect_to_server` method of the example client `mcp-client-rust`. No Anthropic API key is needed for any of them: that client reads the key only when it sends a request to the Messages API, so you can connect and list tools first.

**1. Refuse a second connection.** The client holds a single session.

```rust
if self.session.is_some() {
    bail!("Client is already connected to a server");
}
```

**2. Start the server as a child process.** The first entry of `server_args` is the program, and the entries after it become its arguments. `Command` here is `tokio::process::Command`.

```rust
let mut command = Command::new(&server_args[0]);
command.args(&server_args[1..]);

let process = TokioChildProcess::new(command)
    .with_context(|| format!("Failed to spawn server process for {:?}", server_args))?;
```

**3. Give the client its own identity.** If you skip this, the server is told rmcp's crate name and version in place of yours.

```rust
let config = ClientConfig::new(
    ClientCapabilities::default(),
    Implementation::new("mcp-client-rust", "1.0.0"),
);
```

**4. Negotiate the protocol revision.**

```rust
let session = config
    .serve_with_lifecycle(
        process,
        ClientLifecycleMode::Auto {
            preferred_versions: vec![ProtocolVersion::V_2026_07_28],
            legacy_version: Some(ProtocolVersion::V_2025_11_25),
        },
    )
    .await?;
```

In `Auto` mode the SDK begins by probing `server/discover`, with 2026-07-28 as the preferred revision. Its fallback is the `initialize` handshake of 2025-11-25. The example clients written in Python and TypeScript negotiate in the same manner. Once the call returns, `session.list_all_tools()` fetches the tools that the server advertises.